The Claude Security plugin for Claude Code writes a patch only when its independent review can vouch for three things. First, the change addresses that one finding. Second, it introduces no new vulnerability. Third, it leaves the code's behaviour otherwise unchanged, and a change to which inputs the code accepts counts as a behaviour change. When the review cannot vouch for all three, the plugin gives the user a short note explaining why, in place of a patch.